**Q: Typing `--set runtimeClass.create=false` on every upgrade is annoying. My EKS cluster has several Claude Managed Agents environments sharing one values file for `cma-sandboxes`, so can't I just put `runtimeClass.create: false` in that file?**

Don't. The first release reads that file too, and it is the release that created the RuntimeClass. With `runtimeClass.create: false` in the shared file, the first release's next `helm upgrade` would remove the RuntimeClass that the sandboxes of every environment run under.

A RuntimeClass belongs to the whole Kubernetes cluster rather than to a namespace, and Helm refuses to create an object that another release owns. Only the first release can create it, so the later ones have to opt out individually. Leave the setting out of the file and keep the flag on each later release's install and upgrades.